Two developers on a homebrewing assistant disagree about what their hop-sourcing helper can read once the lead agent hands it a job. Both agents restrict their web lookups, and each also sets a location and a page-size cap.

In a Claude Managed Agents multiagent session (beta, header `managed-agents-2026-04-01`), three rules settle how the `web_search` and `web_fetch` settings of several agents combine:

- `allowed_domains`, the only hosts a tool may reach: a host is reachable only if every list covers it.
- `blocked_domains`, the hosts a tool may never reach: the lists add together.
- `max_content_tokens` (the cap on fetched page content) and `user_location` (search localization): these are not combined. One value applies, taken first from the thread's own tool configuration, then from its caller, then from the session's agent.

The helper therefore reads the overlap of the allow lists, minus every blocked host.